Two files came out of the certificate script for a solar installer's quoting agent, `ca.crt` and `ca.key`, and the developer wonders whether Anthropic needs both before Claude can reach the internal pricing tools.

Only the certificate goes up. MCP tunnels, in research preview on Claude Platform, connect Claude to MCP servers in a private network, and each tunnel needs a registered CA certificate. The **Add certificate** modal window on the tunnel's detail page in the Claude Console refuses private-key material, along with any content that isn't a `BEGIN CERTIFICATE` block.

There are three ways to supply `ca.crt`: pick it with **Choose file**, drag it onto the text area, or paste the PEM block. Files may end in `.pem`, `.crt`, or `.cer` and must be 8 kB or smaller. Managing certificates requires the organization's admin role.